Claude Desktop SSH sessions can fail to connect, or behave differently, with five setups that still work when you run `ssh` in a terminal:

- `ProxyJump`, SSH certificates or Kerberos on Windows
- a `ProxyCommand` that needs shell variables or AWS credentials on macOS or Linux
- a `RemoteCommand` that enters a container
- port forwarding
- a macOS remote machine that connects to other devices on its local network

When your configuration uses none of these, get Claude Desktop's logs to continue troubleshooting the connection.